**Reference: the Allium connector's tools, sorted by verb**

The Claude marketplace page for Allium, a connector for querying and analyzing blockchain data, lists 24 tools. Each name starts with a verb, and sorting by that verb shows which kinds of object share an action. "Explorer" refers to Allium's Explorer queries, the form in which results are saved, and to Explorer visuals.

- **browse:** `browse_docs`
- **search:** `search_docs`, `search_schemas`, `search_dashboards`
- **list:** `list_explorer_queries`, `list_query_schedules`, `list_catalog_metrics`, `list_skills`, `list_compute_profiles`
- **get:** `get_explorer_query`, `get_explorer_visual`, `get_query_run_results`, `get_terminal_results`, `get_catalog_metric`, `get_skill`
- **read:** `read_dashboard`
- **run:** `run_sql_query`, `run_explorer_query`
- **create:** `create_explorer_query`, `create_explorer_visual`
- **delete:** `delete_explorer_query`, `delete_explorer_visual`, `delete_dashboard`, `delete_query_schedules`

Reading the same names by object gives a second view. Explorer queries have the widest set, with create, get, list, run, and delete, while Explorer visuals have create, get, and delete. Dashboards appear with read, search, and delete, and query schedules appear with list and delete.

Documentation can be browsed or searched, and schemas can be searched. SQL is executed through `run_sql_query`, and two tools have results in their names: one for query run results and one for terminal results.

Catalog metrics and skills follow the same pattern as each other, with one list tool and one get tool apiece. Compute profiles have only `list_compute_profiles` among the listed tools.

Singular and plural forms matter when recalling these names. The dashboard deletion tool is the singular `delete_dashboard`, whereas the schedule deletion tool is the plural `delete_query_schedules`.